**Decision guide: which Circle Skills skill fits the job?**

The Circle Skills plugin, listed in the Claude marketplace on claude.com, has skills that include accept-agent-payments, agent-wallet-policy, bridge-stablecoin, fund-agent-wallet, pay-via-agent-wallet and recover-eco-funds. The questions below sort out three of them, each tied to a distinct situation involving the stablecoin USDC.

**Do you want to earn money from something you offer?** Choose accept-agent-payments. It is written for developers who want to monetize a resource, and the resource can be a model, a dataset, a tool, a service, an endpoint, an API or something agent-facing. The payment methods and standards it names are Circle USDC pay-per-call payments, Gateway Nanopayments, x402 and HTTP 402.

**Do you want to see how much an agent wallet is allowed to spend?** Choose agent-wallet-policy. Through the `circle` CLI, a command-line tool, it views the spending policy on a Circle agent wallet. You see the monthly, weekly, daily and per-transaction caps in USDC. Its stated use is for when a user wants to inspect the current limits.

**Do you need USDC back from an old Eco deposit?** Choose recover-eco-funds, after checking that your case matches its conditions. The deposit must be a legacy Circle CLI Gateway deposit made with this option:

```
--method eco
```

The deposit's fixed refund recipient must also be, in the description's words, "the SCA's backing EOA". The skill is meant for legacy Eco intents, for example ones that are stuck or have expired.